**The life of a skill, in sequence**

Anthropic's AI-native SDLC playbook (August 21, 2026) treats skills as the means by which an organization turns institutional knowledge into something operational: explicit instructions that are version-controlled, broadly applied and centrally updated when policy changes. A team's first skill passes through these phases.

**Before writing.** The team needs one policy with a named owner and a written source of truth. A CLAUDE.md, the repo file holding the agent's working knowledge, helps, but a skill does not depend on one.

**Choosing the subject.** The team picks one piece of knowledge that is enforced inconsistently today. A security standard, an API design convention or a brand rule would qualify. The playbook's rule of thumb reserves skills for institutional knowledge that must be applied consistently and excludes components that belong in CLAUDE.md or a prompt.

**Writing.** An engineer drafts the skill from the policy owner's source of truth, with Claude's help. The result is a folder containing a SKILL.md, in which the frontmatter states when the skill triggers and the body states what to do.

**Distributing.** There are two routes. The folder can sit in the repo at `.claude/skills/<name>/`, where it ships with the code, or a plugin can distribute it organization-wide.

**Watching the results.** PR review findings that cite the policy are the lagging indicator, and they should drop towards zero. If they don't, either the skill is failing to trigger or its wording has drifted from the official policy.

**After a policy change.** The leading indicator measures the time from the policy owner's approval of the change to the merge of the updated skill.